**Q: We've run agents in production for a while and I always end up building change logging. For Claude Managed Agents memory stores, is there built-in history of what the agent wrote?**

Yes. In a memory store (beta), the text documents that an agent keeps across sessions are called memories, and each change to one of them produces a memory version. Versions are immutable, so an entry in the history cannot be altered afterward.

That gives you two things for everything the agent writes. The first is an audit trail of changes. The second is point-in-time recovery, meaning you can get back to how a memory looked at an earlier moment.